**Knee scans arriving with physiotherapy referrals**

A physiotherapy practice receives referrals with MRI images attached. The developer of its intake tool wonders whether Claude Opus 5.6 could state which ligament is damaged, so that appointments get sorted automatically.

Claude's vision on the Claude API does not fit that use. Claude Opus 5.6, like other Claude models, can analyze general medical images, but complex diagnostic scans such as MRIs and CTs are outside what it is designed to interpret. Whatever it says about a medical picture also cannot stand in for a professional's advice or diagnosis.

The developer routes MRI and CT files straight to the clinicians. The Messages API is kept for simpler material, such as general medical illustrations used in exercise handouts, and a physiotherapist reviews the resulting text before a patient sees it.